The review-reputation skill, part of Anthropic's Small Business plugin in the GitHub repository anthropics/knowledge-work-plugins, includes a rule for the case where HubSpot returns 0 tickets. Claude is told to record this line in the Sources section of the report and continue:

```
HubSpot tickets: 0
```

A connector issue is flagged only if authentication itself fails. The skill's reasoning is that test portals and new accounts legitimately have 0 tickets, so an empty result is not an error.